**`CLAUDE_CODE_RESUME_HINT_COMMAND` in Claude Code**

`CLAUDE_CODE_RESUME_HINT_COMMAND` is meant for a wrapper script, a script that starts Claude Code on your behalf. Set it inside the wrapper to the name you type to run that wrapper. With the value `mytool`, a local session prints `mytool --resume <session-id>` at exit where it would otherwise print `claude --resume <session-id>`. Claude Code ignores names that don't match `^\w[\w-]*$`, and it ignores the variable in a settings file's `env` block. It needs v2.1.323 or later.

```bash
export CLAUDE_CODE_RESUME_HINT_COMMAND="mytool"
claude
```